A support chatbot for a bicycle shop accepts a link parameter naming the manual to consult, and the backend pastes that value straight into its request to Claude. During testing, a teammate swaps in another identifier and gets a summary of a file uploaded by an unrelated internal tool.

That result follows from how the Claude Files API scopes files. A file belongs to the workspace it was uploaded in, and any request in that workspace can reference it by `file_id`. Files are not tied to an end user, a conversation or a session, and any API key with access to the workspace can reach them.

An application must never accept file IDs from untrusted sources such as a link parameter. The backend should choose the `file_id` from its own records. Files that must stay separate belong in their own workspace, accessed only with keys scoped to that workspace.